**Retrieve Message Batch results** is a Claude API endpoint, listed among the beta Messages endpoints, that streams the results of a Message Batch as a `.jsonl` file. A Message Batch is a group of requests that are processed under one batch ID. The endpoint uses the GET method and has a single path parameter, `message_batch_id`, a string that holds the ID of the Message Batch whose results you want.

```
GET /v1/messages/batches/{message_batch_id}/results
```